A support technician hears that subtitles work in some of a client's Zoom meetings and not in others, and she wants her Windows app to report which options are switched on. The Zoom Meeting SDK's caption interface, `IClosedCaptionController`, has seven feature-availability checks. The Zoom plugin's Windows example prints them all in a function named `checkTranscriptionFeatures()`, under these labels:

- `IsCaptionsEnabled()`: captions enabled
- `IsLiveTranscriptionFeatureEnabled()`: live transcription feature
- `IsMeetingManualCaptionEnabled()`: manual caption enabled
- `IsMultiLanguageTranscriptionEnabled()`: multi-language transcription
- `IsReceiveSpokenLanguageContentEnabled()`: receive spoken language
- `IsRequestToStartLiveTranscriptionEnabled()`: request to start enabled
- `IsTextLiveTranslationEnabled()`: text translation enabled

The function returns at once if the controller pointer is null. Each line follows one pattern:

```cpp
if (!g_captionController) return;

std::cout << "Captions enabled: "
          << g_captionController->IsCaptionsEnabled() << std::endl;
```